Productivity work was covered by four newly named partners when Anthropic announced additions to Claude Marketplace on November 4, 2026. Those partners were Asana, Glean, monday, and Zoom. Their listings sit in the Marketplace, where teams look for partner agents and products to get more from Claude, beside new entries for security, development infrastructure, and marketing and creative work.